**What is Ironclad Contracts in the Claude marketplace?**

Ironclad Contracts is a plugin listed in the Claude marketplace at claude.com/marketplace/plugins/ironclad. It does two jobs. The first is plain-language search over contracts, meant to get a team to contract answers faster. The second is managing contractual obligations, which the plugin handles through tools that create, read, list and update them. The listing sums this up as "Plain language search for faster contract answers and manage your contractual obligations". Ironclad's MCP server sits behind the plugin and connects Claude to a user's Ironclad contract repository and workflows. The obligation tools work only with Ironclad's Obligations add-on.